**How do I get the list of people in a group through the Claude Compliance API?**

The endpoint for this in the Claude Compliance API is called List Compliance Group Members. You send a `GET` request to a path that contains the group's identifier:

```
GET /v1/compliance/groups/{group_id}/members
```

The part in braces, `{group_id}`, is a path parameter, which means you replace it with the identifier of the group whose members you want listed. The group is chosen by that segment of the URL, placed between `groups` and `members`. To list the members of a different group, make the same `GET` request with that other group's `group_id` in the path.